# The Escalation Rule in `/math-proof:siege`

`/math-proof:siege` is the multi-agent skill of the math-proof plugin in the anthropics/claude-plugins-official repository. It works on one hard mathematics problem in rounds. A judge writes a wave of self-contained queries each round, fresh workers (called "engines" in the briefs) answer them, and the judge keeps a ledger in which one claim is tagged [GOAL].

The plan brief that the judge receives contains a placeholder, {ESC_WAVE}. It is empty in every round before ESC_ROUND, and from round ESC_ROUND onward it holds the Escalation rule. That rule is conditional: it governs a round only while no complete written proof or refutation of the [GOAL] claim is in hand. As soon as one exists, the audit rule and the shrunken wave take over, and the rule's items (a)–(c) are ignored.

Escalated workers have a much larger thinking budget than those of the opening rounds, and a wave may hold up to {CAP} queries. The judge is told to use most of that cap on the missing statement, meaning the one unproved statement its chain of reasoning still needs, stated in full. Surveys and breadth for its own sake are ruled out.

Item (a) says that every query attacks. A query attempts the missing statement, the [GOAL] claim, or a question whose answer would settle or strictly reduce one of them, and settling it for part of the objects only is not a reduction. Writing up, polishing, re-deriving or verifying results that do not complete the [GOAL] chain waits for the proof-writing steps after the rounds, which have their own query budget.

Asking a worker to recall or reconstruct a proof from the literature is also excluded. The workers have no library to consult, so such a task gives them nothing to reason with. Invoking known theorems within an attack is fine.